`anthropic-version`, `anthropic-beta` and `anthropic-workspace-id` are headers accepted by List Tunnel Certificates (`GET /v1/tunnels/{tunnel_id}/certificates`) in the Claude API. `anthropic-version` and `anthropic-workspace-id` are optional strings. `anthropic-beta` is an array of `AnthropicBeta` values, and for the Tunnels API it must include `mcp-tunnels-2026-06-22`. That requirement comes from the Tunnels API being in research preview, which also means it may change without a deprecation period.